**Turning on Research in Claude**

*Where's the switch for Research? I want an in-depth analysis of my target companies, not a quick lookup.*

Open the (+) menu in the chat bar and enable Research from there. Research is Claude's feature for more in-depth analysis: it searches your tools and the web, then hands back a thorough report with source citations. Once it's on, describe what you want examined, for example the companies and roles in your career plan.

If all you need is one quick, specific answer, such as a detail about a company or a recent industry event, Web Search is the better fit and you can leave Research off.